# Questions from Claude Code plugin authors

**How could a plugin collect configuration from its user?**
Claude Code 2.1.83 (March 25, 2026) made plugin options, declared in `manifest.userConfig`, available externally. A plugin could then prompt for its configuration at the moment it was enabled.

**Where did secret values go?**
An option marked `sensitive: true` received protected storage, and the location depended on the platform. On macOS the value went into the keychain. On other platforms it went into a protected credentials file.

**Why might a plugin's MCP server not run for one organization's users?**
A plugin can include an MCP (Model Context Protocol) server. If that server duplicated a connector managed by the user's organization, 2.1.83 suppressed the plugin's copy so that no second connection ran.

**When did users receive upstream changes?**
For ref-tracked plugins, version 2.1.81 (March 20, 2026) improved freshness by re-cloning the plugin on every load. That release also changed session resumption: a session that had been in a worktree switched back to it when resumed, which applied to authors who developed a plugin in a worktree.

**Did an MCP server need Dynamic Client Registration for OAuth?**
Version 2.1.81 covered servers that lacked it. Claude Code's MCP OAuth gained support for Client ID Metadata Document, abbreviated CIMD and also identified as SEP-991, for servers without Dynamic Client Registration.

**Which version carried which change?**
Re-cloning, worktree resumption and CIMD arrived in 2.1.81. External plugin options and duplicate suppression followed five days later in 2.1.83.